In the `manifest.json` of a claude-desktop-buddy character pack, the folder that defines a custom GIF pet, each value in `states` can be a single filename or an array of filenames. Arrays rotate: each loop-end advances to the next GIF. The README calls this useful for an idle activity carousel, so that the home screen doesn't loop one clip forever.

```json
"sleep": "sleep.gif",
"idle": ["idle_0.gif", "idle_1.gif", "idle_2.gif"],
```